**The specs for Claude Sonnet 5 list two "cutoff" dates. Are they different, and what does "reliable" mean there?**

For Claude Sonnet 5 the two dates coincide: the reliable knowledge cutoff is January 2026, and the training data cutoff is January 2026 too. The reliable knowledge cutoff is the date through which a model's knowledge is most extensive and reliable.

Neither date is the release date, which for Claude Sonnet 5 was June 30, 2026. If your application needs a Sonnet model with later knowledge, Claude Sonnet 5.6, the current Sonnet model, has a reliable knowledge cutoff of October 2026.